A regional bank has just hired a handful of interns who have not been placed on any team with its own Claude Code configuration. Their onboarding coordinator, Daniel, asks the administrator what settings these interns will get in the meantime.

That depends on the default Claude Code managed settings. When the organization is in `rbac_groups` mode, members who belong to no RBAC Group listed in `rbac_group_order` receive the default settings. An RBAC Group is a group that members belong to, and `rbac_group_order` is the organization's ordering of those groups. The interns sit outside every ordered group, so in that mode the default applies to them. The administrator can check what it contains through the beta Claude Code Managed Settings API:

```
GET /v1/organizations/claude_code/managed_settings/rbac_group_default
```